**`claude agents` just asked whether I trust this folder. It never did before. Bug?**

It's intended. Claude Code 2.1.225, released August 8, 2026, added a workspace trust prompt to this command:

```
claude agents
```

The prompt appears for untrusted directories. Plain `claude` already behaved this way, and the 2.1.225 change made `claude agents` match it. If you recently updated from an earlier version and ran `claude agents` in a directory that isn't trusted, such as a project you just downloaded, you are seeing the same kind of trust question that `claude` asks. Running `claude --version` will confirm whether you have 2.1.225 or later.